Anthropic and Box's webinar "AI agents in the Enterprise" listed five things that viewers would learn. Three of them were general topics: the evolution of AI agents and their business impact, real-world implementation strategies and lessons learned, and best practices for enterprise deployment. The other two were Box's use of Claude to power enterprise AI agents and a live demonstration of Claude Code and agent capabilities.